**Can two of our organizations both link the same AWS account in Anthropic's Verification Portal? The second one gets "This account is already linked somewhere else".**

No. A cloud account, whether it's an AWS account, a Google Cloud project, or an Azure subscription, can be linked in only one place at a time. That's also why trying again won't change the result.

Start by checking whether another of your organizations holds the link, which sounds likely in your case. If you want the account under the second organization instead, it has to be moved, and you request that by contacting your account team or Anthropic support.